Referrals, reviews, and UGC (user-generated content) measure advocacy, while churn reduction, upsell, and NPS (Net Promoter Score) measure retention. Signups, demos, purchases, and pipeline track conversion. Consideration is gauged by content engagement, email signups, and webinar attendance, and awareness by reach, impressions, and share of voice. This pairing of five campaign objective types with their measures comes from the campaign-plan skill in Anthropic's Marketing plugin, which generates marketing campaign briefs.